Dmitri, a developer at a property management firm, wrote a small program that lets an AI app look up maintenance tickets. It runs on his laptop, and colleagues keep asking whether something similar could live on the internet.

It can. The Model Context Protocol (MCP) is an open standard, created by Anthropic, that AI applications use to connect to tools and data. MCP servers once ran only locally, as Dmitri's does. Developers can now build and host remote MCP servers, which talk to AI apps over the internet and give models access to internet-hosted tools and data. Dmitri can host his ticket lookup as a remote MCP server, and Claude can then reach it through a custom connector, the feature that links Claude to such servers.